# Questions and Answers on the Labels in ip-legal Clearance Output

The `clearance` skill in Anthropic's IP Counsel plugin (`ip-legal`, in the anthropics/claude-for-legal repository) screens proposed trademarks and attaches labels that tell readers how far to rely on the result.

**What appears at the top of each output?**
The skill tells Claude to open every output with a disclaimer that begins "This is a first pass, not a clearance opinion." Among other points, it says that a registered trademark attorney evaluates before anyone adopts, files or invests in the mark.

**May the disclaimer be left out or toned down?**
No. Claude is instructed neither to drop it nor to soften it.

**Why is the skill so strict about it?**
The skill calls this disclaimer the loudest guardrail in the plugin and explains it through reversibility. Missing a conflict is a one-way door, with examples such as a logo on trucks, a launched product or a filed TM application, each with a problem underneath. Flagging too much is a two-way door, since the attorney narrows the list in review. Claude is told to stay on the two-way side.

**What does a provisional tag mean?**
It marks a run made without a configured practice profile, the file describing the user's practice. When that file still holds `[PLACEHOLDER]` or `[Your Company Name]`, the user may say "provisional." The run then assumes US jurisdiction, middle risk appetite, a lawyer role and no playbook, and every output carries `[PROVISIONAL — configure your profile for tailored output]`.

**What is the alternative to a provisional run?**
The user can run `/ip-legal:cold-start-interview`, which the skill puts at 2 minutes, to configure the profile and get a run tailored to the practice.